**Q: We'd like to wind down our own S3 bucket but otherwise leave our Enterprise Frontier Safeguards workspaces as they are. Doable? And what goes first?**

They won't stay as they are: a workspace that stops sending Sealed Safety Data to your bucket leaves Enterprise Frontier Safeguards (EFS), the beta feature that the bucket serves. If you want different storage rather than an exit, move the workspaces to a new bucket instead. If leaving is the goal, the order matters. Take the bucket off each workspace first, keep the bucket while it shows as **Draining**, and remove Anthropic's access to it last. Before you remove a workspace's bucket, respond to its open Safety Cases and wait until they close, or Anthropic might not read your response file.